**Reference: where the Claude effort parameter is available and where it is set**

Effort lets a developer trade response thoroughness against token efficiency on a single Claude model. It is offered on select models only, and it is eligible for zero data retention and HIPAA readiness.

Two products on the Claude API expose it, and in both it is always on.

| Product | Where to set it | When nothing is set |
| --- | --- | --- |
| Messages API | `output_config.effort` on the request | The model's default level applies |
| Managed Agents | `effort` on the agent's model object, or in a session's model override | A default level applies, and for some models it differs from the Messages API default |

On the Claude API, both products support effort for an identical set of models:

* **Fable:** Claude Fable 5.2, Claude Fable 5.1, Claude Fable 5
* **Mythos:** Claude Mythos 5.2, Claude Mythos 5.1, Claude Mythos 5, Claude Mythos Preview
* **Opus:** Claude Opus 5.6, 5.5, 5, 4.8, 4.7, 4.6 and 4.5
* **Sonnet:** Claude Sonnet 5.6, 5.5, 5 and 4.6
* **Haiku:** Claude Haiku 5.5

This list describes the Claude API. Model coverage on other platforms, such as Amazon Bedrock, is listed separately and can differ.

Claude Opus 4.5 appears in the list but is deprecated on Anthropic-operated platforms. Its retirement on partner-operated platforms follows schedules that those platforms set themselves.